Whose data a Zoom app reaches, and whether it only views that data or also manages it, can be read from the end of a classic OAuth scope name in the Phone SMS, Phone voicemail and Recording families. Viewing your own data takes `:read`, and managing it as well takes `:write`. Extending either one to all users adds `:admin`, giving `:read:admin` and `:write:admin`. Viewing and managing subaccounts' data uses `:master`, as in `phone_voicemail:master`. These descriptions appear in the Zoom plugin's `classic-scopes.md`, part of Anthropic's knowledge-work-plugins GitHub repository.